**Q: I've run the A/B/C experiment for our Claude API preserved-thinking migration. I was going to send my lead one overall score. What should the report really contain?**

A single overall score leaves out most of the result. Report these side by side, broken out per traffic class:

- The three eval scores: Arm 1 (today's harness, existing score), Arm 2 (the unchanged harness with `drop_block`) and Arm 3 (the fixed harness with `drop_block`).
- The token usage.
- The two drop counts, from Arm 2 and Arm 3.

There are two drop counts because those are the arms that set `drop_block`, which drops invalidated `thinking` blocks instead of failing the request on models with preserved thinking, such as Claude Fable 5.1. Count new dropped blocks per conversation rather than entries per request, since one stale block fails again on every later request that replays it.